`mount_path` sets where an uploaded file is mounted in a Claude Managed Agents session, and its value must be an absolute path. It sits in a `resources` entry beside `type: 'file'` and the `file_id` returned by the upload. In the TypeScript SDK:

```ts
const uploaded = await client.beta.files.upload({ file })
const session = await client.beta.sessions.create({
  /* ... */
  resources: [{ type: 'file', file_id: uploaded.id, mount_path: '/data.csv' }],
})
```

Here `/data.csv` qualifies because it begins at the root, whereas a relative path such as `data.csv` does not meet the requirement.